**Retiring a draft when the final message lands**

Once the authoritative `agent.message` arrives on a Claude Managed Agents (beta) stream, its draft should leave the Python client's ID-keyed `previews` dict. Earlier fragments were applied without removal, through `accumulate_managed_agents_event(previews.get(event.event_id), event)`. The final event takes the entry out in the same call that applies the record, and the join expression used for drafts reads its text as well. The removal comes from `pop`:

```python
preview = accumulate_managed_agents_event(previews.pop(event.id, None), event)
text = "".join(block.text for block in preview.content)
```